**Q: Provider refuses my session's model, Claude Code picks another one. How do I make it stop?**

Set the environment variable `CLAUDE_CODE_DISABLE_MODEL_ACCESS_FALLBACK` to `1`. From Claude Code v2.1.285 onward, this keeps Claude Code from moving to a model of its own choosing when your provider refuses the model the session is using.

```bash
export CLAUDE_CODE_DISABLE_MODEL_ACCESS_FALLBACK=1
claude
```

One fallback remains outside the variable's reach. On Amazon Bedrock and Google Cloud's Agent Platform, Claude Code runs startup model checks, and it still falls back during those checks even with the variable set.